**Timeline: how one company's Slack workspaces enter Claude Tag**

A fictional furniture retailer with a Claude Enterprise organization plans to use the Claude Tag API, a beta (header `experimental-claude-tag-2026-10-21`) that only such organizations can use. The sequence shows when its workspaces become *set up*, the state in which Claude Tag holds a settings record for them.

**Monday.** An organization owner connects the head-office Slack workspace in claude.ai. The connection sets the workspace up, and the retailer owns the workspace and its channels while the connection stays active.

**Tuesday.** The owner connects the Slack Enterprise Grid that holds the store workspaces. Shortly afterward, up to 200 of the Grid's workspaces are set up.

**Wednesday.** A developer notices that a store workspace the retailer owns isn't set up. Two events can change that. One is Claude's first use in the workspace. The other is the first Set Up Slack Channel request for a channel inside it. The developer sends that request, which sets up the workspace along with the channel. Among the API's endpoints, only Set Up Slack Channel can set up a workspace.

**Thursday.** A manager asks for a report of every channel at head office. List Slack Channels returns just the channels that are set up, so the developer takes the full channel list from Slack, which holds it. List Slack Workspaces has the same limit and shows only workspaces that are set up.

**Friday.** A store closes, and the developer looks for a request that deletes its workspace record. The Claude Tag API has no endpoint that removes a workspace.